**A fantasy-football lineup locked in too early**

A fantasy-football app asks Claude for a weekly lineup as schema-shaped JSON and saves it as soon as it parses. Some saved lineups ignore the season simulation, which was still crunching when the JSON came back.

The app combines structured outputs with async tools on the Claude Messages API. That pairing is supported, but Claude can end its turn while a call is running, so a JSON response isn't always the final answer.

There are two ways to tell the difference. The first is to give the schema a field that says whether the work has finished. The field name is the developer's choice:

```json
{"lineup": [], "simulation_finished": false}
```

The second is for the app to check its own running calls before it treats the response as final. Here, that means saving the lineup only when no simulation call is still open.